The Usage and Cost Analytics API on Claude Platform reports usage and cost for an organization's default workspace under that workspace's own `wrkspc_` ID. The legacy Usage and Cost API handles it differently: its reports show `null` as the `workspace_id` for the default workspace. Code that groups spend by workspace therefore sees a different value for the same workspace depending on which API it reads.